**Our Claude Managed Agents agent has the built-in tools plus a GitHub MCP server. What policy would you put on each?**

Give them different ones. For `agent_toolset_20260401`, the set of prebuilt tools, `auto` is the recommended permission policy: the server evaluates each call and runs it, denies it or pauses for you. You have to set it yourself, because that toolset defaults to `always_allow`.

For the GitHub `mcp_toolset`, leave the `always_ask` default alone, so each call waits for a `user.tool_confirmation` event. An MCP toolset does accept `auto`, but the consequence is that calls to a third-party service can run with no one reviewing them. Make that switch only when whoever the agent serves has asked for fewer approvals.